# How to try an Inference hooks policy in shadow mode

Inference hooks let a Claude Enterprise organization hold prompts, tool calls, and (in beta) uploaded files for a verdict from its AI security server. Shadow mode lets you watch those verdicts on live traffic so that you can tune the policy before it blocks people. You need the `organization:manage` permission, held only by the Owner and Primary owner roles.

1. On the Inference hooks settings page in claude.ai, find **Failure handling** and set **Mode** to **Shadow mode**.
2. Turn on **Enforce verdicts** and confirm. Your server is never contacted while this switch is off.
3. Look for the **Shadow mode — not blocking** badge, which the page displays while the mode is active.
4. Review your server's verdicts. It receives whatever you chose to check and responds just as it would under enforcement, but requests continue to the model after a deny, and also when the server is unreachable.
5. If you have a rule on Microsoft Purview sensitivity labels, upload files that your organization labeled and confirm the results before depending on it. Check that it never allows a file merely because no label turned up, since anyone who can edit a file can change or delete its labels.
6. To finish, return **Mode** to **Allow the request** or **Block the request**. With enforcement on, verdicts take effect again.

Two switches affect what you see along the way. When **Validate tool calls** is on, tool call frames, which carry the tool calls in Claude's responses, reach your server too, and none of those calls is blocked. When **Check files** is on, a small number of files can still be refused in shadow mode. One such case is when Anthropic can't read your organization's settings.